# Choosing the right Delete External Key request for your platform

Delete External Key, the Claude API operation that removes an external key config, has a different host and a different way of authenticating on each of three platforms. Pick the request that matches the platform you call Claude through.

**If you call the Claude API directly,** use `api.anthropic.com` and present the API key as a Bearer token.

```bash
curl https://api.anthropic.com/v1/organizations/external_keys/$EXTERNAL_KEY_ID \
    -X DELETE \
    -H 'anthropic-version: 2026-10-21' \
    -H "Authorization: Bearer $ANTHROPIC_API_KEY"
```

**If you use Claude Platform on AWS,** the host contains your region, curl signs the request with AWS SigV4, and an `anthropic-workspace-id` header is sent.

```bash
curl https://aws-external-anthropic.$AWS_REGION.api.aws/v1/organizations/external_keys/$EXTERNAL_KEY_ID \
    -X DELETE \
    -H 'anthropic-version: 2026-10-21' \
    --aws-sigv4 "aws:amz:$AWS_REGION:aws-external-anthropic" \
    --user "$AWS_ACCESS_KEY_ID:$AWS_SECRET_ACCESS_KEY" \
    -H "x-amz-security-token: $AWS_SESSION_TOKEN" \
    -H "anthropic-workspace-id: $ANTHROPIC_AWS_WORKSPACE_ID"
```

**If you use Google Cloud (Anthropic managed),** the request goes through `claude.googleapis.com`, the path includes your project, and the Bearer token is a gcloud application-default access token.

```bash
curl https://claude.googleapis.com/v1/projects/$ANTHROPIC_GOOGLE_CLOUD_PROJECT/locations/global/claudeOrganization/invoke/v1/organizations/external_keys/$EXTERNAL_KEY_ID \
    -X DELETE \
    -H 'anthropic-version: 2026-10-21' \
    -H "Authorization: Bearer $(gcloud auth application-default print-access-token)"
```

Several parts stay constant across the three. Each URL ends in `/v1/organizations/external_keys/` followed by the ID of the External Key, and each request uses the `DELETE` method. All three also send `anthropic-version: 2026-10-21`, although that header, which takes a string, is optional for this endpoint.